Keeping plugin-packed MCP bundles off in Claude Desktop depends on where tasks run, as of v20.10192.0 from 2026-12-29. If tasks don't run on the user's computer, `isLocalDevMcpEnabled` makes the decision. If they do, the administrator has two managed configuration choices, and both also keep off bundles that are signed. One is an explicit `false` for `isDesktopExtensionEnabled`, since an unset value doesn't do it. The other is `true` for `isDesktopExtensionSignatureRequired`.